Team members don't each redeem their own Claude API allowance. Their per-seat amounts are gathered into one shared balance worth at most $500 per month, however many seats the plan has. A single person, who must be the team's Owner or Primary Owner, collects it by linking one Claude Console organization. This one-claim arrangement is how the Team plan's pooled monthly API credit for the Claude Platform works.